# Troubleshooting Claude Tag API responses

The entries below cover the Claude Tag API, the beta interface that Claude Enterprise organizations use to manage Claude Tag in Slack.

**`409` when adding a credential or domain entry to a Claude Tag Bundle.** Check the error code. `credential_already_exists` or `domain_already_exists` means that the same entry is already there, and the API declined to create a duplicate.

**`409` conflict when changing a setting or a Bundle's instructions.** Another caller may have changed the same thing while your request was running. Changes that land in sequence behave differently: requests carry no precondition, so the later write replaces the earlier one.

**`404` on `DELETE`.** If this was a retry, the resource is already gone. For a credential, another explanation is that someone replaced its secret in claude.ai, after which that ID returns `404`.

**`400` on the second page of a list.** Compare its query parameters with the first request. Only `page`, which carries the cursor, should differ. Altering `include_inherited`, the choice between stored and inherited values, triggers `400`.

**No rate-limit headers on the response.** After the API checks a request against its rate-limit budget, it adds `anthropic-ratelimit-requests-limit`, `anthropic-ratelimit-requests-remaining` and `anthropic-ratelimit-requests-reset`, regardless of status. A request turned away earlier receives none of them. That happens when:

- the key, scope or headers are wrong;
- the organization doesn't have the API, so each request gets `404`;
- the organization isn't enabled for changes or has a restricted compliance configuration, which yields an access error.